# Questions about the Anthropic Java SDK's default behavior

A client created with `AnthropicOkHttpClient.builder().fromEnv().build()` already has retry and timeout rules, even though the code sets none. These answers describe what the Anthropic Java SDK does on Claude API calls when nothing has been customized.

**If a call fails, does my code see the exception right away?**

That depends on the failure. For errors that the SDK treats as retryable, it sends the request again up to two more times. Counting the original call, a request gets three attempts at most.

**How long is the pause before the next attempt?**

The API can name the delay in a `retry-after` response header, and the SDK waits for that length of time. Without the header, the SDK falls back to a short exponential backoff, meaning a wait that grows from one attempt to the next.

**How long can a regular request take?**

Ten minutes. That default timeout covers non-streaming requests, where the response arrives as a single object.

**Do streams follow the same rule?**

Streams have their own default, which measures silence. Once a stream has started, five minutes without any data makes it fail. A different limit is built with the `Timeout` class and passed as the `timeout` of the streaming request:

```java
Timeout.builder().read(Duration.ofMinutes(15)).build()
```

This value allows 15 minutes between pieces of data. Passing `Duration.ZERO` to `read` removes the limit.